**Claude Tag: app not installed versus setup not finished**

Claude Tag can fail to respond in Slack for two reasons that need different admins.

- Typing `@Claude` doesn't show **Claude** with an **APP** badge in the suggestion list. The Claude app isn't installed in the workspace, so ask your Slack admin to install it.
- The mention sends but Claude doesn't reply. Setup isn't finished for that channel, so ask your Claude organization admin to enable Claude Tag for it, and give them the channel name.